# How to Collect the `.env` Values for a Zoom Team Chat App

The partner-built Zoom plugin for Claude, published in Anthropic's knowledge-work-plugins repository, has a team-chat skill whose environment variable reference says where each setting of a Zoom Team Chat app is found. These steps cover four locations from that reference. A `.env` file is the file of name-and-value settings that receives the values.

1. **Copy the two required credentials.** In Zoom Marketplace, open the Team Chat app and go to App Credentials. Take the value for `ZOOM_CLIENT_ID`, which is the app's OAuth identity, and the value for `ZOOM_CLIENT_SECRET`, which serves the OAuth token exchange.
2. **Add the callback URL if the app uses the OAuth code flow.** `ZOOM_REDIRECT_URI` is the callback URL for installs and auth. Look for it in the OAuth redirect/allow list in Zoom Marketplace.
3. **Fetch the secret token.** Under Event Subscriptions in Zoom Marketplace, the Secret Token entry supplies `ZOOM_SECRET_TOKEN`. The reference rates this key as recommended, and its purpose is verifying the signatures on events and webhooks.
4. **Record the bot identifier for chatbot flows.** `ZOOM_BOT_JID` identifies the target bot. It is found in the Team Chat app/chatbot configuration after setup.

An app that uses both the OAuth code flow and chatbot flows, and that takes the recommended key, ends up with these five entries to fill in:

```
ZOOM_CLIENT_ID=
ZOOM_CLIENT_SECRET=
ZOOM_REDIRECT_URI=
ZOOM_SECRET_TOKEN=
ZOOM_BOT_JID=
```